Every time he opens a new terminal, the developer of a bird-sighting log copies AWS keys into `export` lines so that cURL can reach Claude on Amazon Bedrock. His AWS CLI is already configured, so a single command replaces the copying:

```bash
eval "$(aws configure export-credentials --format env)"
```

It sets the AWS credential environment variables from the AWS CLI configuration. cURL then signs a request to Bedrock's `bedrock-runtime` endpoint by reading them in these options:

```bash
--aws-sigv4 "aws:amz:us-west-2:bedrock" \
-u "$AWS_ACCESS_KEY_ID:$AWS_SECRET_ACCESS_KEY" \
-H "x-amz-security-token: $AWS_SESSION_TOKEN"
```

The `eval` line goes ahead of the `curl` command in the same shell or script. The AWS CLI for this setup should be version `2.13.23` or newer, and `aws sts get-caller-identity` confirms that its credentials work. Model IDs with a colon need cURL 8.9.0 or later.